**The `my-skill` example: four frontmatter fields in Claude Code**

`my-skill` is a sample Claude Code `SKILL.md` that sets four frontmatter fields: `name`, `description`, `disable-model-invocation` and `allowed-tools`. Each field sits on its own line between an opening and a closing `---`, and the skill's Markdown instructions come afterward. The `allowed-tools` value lists two tools, `Read` and `Grep`, separated by a space.

```yaml
---
name: my-skill
description: What this skill does
disable-model-invocation: true
allowed-tools: Read Grep
---

Your skill instructions here...
```